**Our self-hosted sandbox has no internet access at all, yet the agent just cited a web page. How, and where do I turn that off?**

`web_search` and `web_fetch` run on Anthropic's servers in both cloud and self-hosted Claude Managed Agents environments. Their requests don't leave from your container, so your VPC and firewall rules don't apply to them. Two other levels govern them:

1. **The agent toolset.** Use `enabled` to turn a tool off, or restrict it with `allowed_domains` / `blocked_domains`.
2. **The organization's web settings**, found on the Capabilities page of the Console.

Keep your network rules as well. They control traffic from tools that do execute in the sandbox, such as bash, and a self-hosted sandbox has no default egress restriction.